**Briefing: who makes the Tableau plugin for Claude, and three of its tool groups**

*Developer status.* The Tableau plugin listed in the Claude marketplace shows the developer tier "Verified." Anthropic applies the term to plugins that come from developers whose identity it has verified, so the label concerns the identity of the developer, which here is Tableau.

*Extract refresh tasks.* The plugin has three tools for these tasks. They are `list-extract-refresh-tasks`, `update-cloud-extract-refresh-task` and `delete-extract-refresh-task`. Among all the tools on the listing, `update-cloud-extract-refresh-task` is the only one whose name begins with `update`.

*Jobs, users, projects and the token tool.* Three object types appear only through a listing tool: `list-jobs`, `list-users` and `list-projects`. No tool beginning with `get`, `update` or `delete` is named for jobs, users or projects. A further tool, `get-oauth-token`, stands apart from the families named after data sources, workbooks and views.

*Pulse metrics.* Three tools carry `pulse` in their names, and all three begin with `list`:

1. `list-all-pulse-metric-definitions`
2. `list-pulse-metric-definitions-from-definition-ids`
3. `list-pulse-metrics-from-metric-definition-id`

These names are easy to confuse. The first and second refer to metric definitions, while the third refers to metrics. The second ends in the plural `definition-ids`, and the third ends in the singular `metric-definition-id`. Only the first contains the word `all`.

*Tally.* The groups covered here account for ten tools: three for extract refresh tasks, three for Pulse metrics, three standalone listing tools and the OAuth token tool.